The sandbox's network prompt in Claude Code changed in version 2.1.349. A sandboxed command that goes to a site you haven't allowed now fails at once, and a card asks about the site after the turn. Pressing `Ctrl+X O` allows it for this session, and pressing `Ctrl+X Y` allows it always. Claude then retries.